**Why Anthropic built Claude Dashboards and Claude Motion**

Claude Dashboards and Claude Motion, announced in beta on October 8, 2026, respond to two problems Anthropic described: asking questions about company data usually means filing a ticket or writing SQL, and ideas that would land better in motion usually end up as another static slide. In both products, Claude makes the first version and the user decides what gets shared. Each chart in a dashboard shows the query behind it, and each animation is built as code the user can edit.